During a morning test, a backend engineer at a fitness startup watches his live-class app refuse to let anyone into the video room. The message on screen reads "Invalid signature", and he wants to know which part of the system to look at.

His app runs on the Zoom Video SDK, and the Zoom plugin for Claude, a partner-built plugin in the anthropics/knowledge-work-plugins repository, lists this error in its Video SDK troubleshooting reference under failures to join a session. The possible cause it gives is a problem with the JWT, the token behind the signature: it may be malformed or it may have expired. The solution is the same in both cases, which is to regenerate the signature server-side. The engineer therefore has his server produce a fresh signature and tries the join again with the new one.